Having wrapped the trigger of a tool-result clearing edit in a union, a Go developer might expect the neighboring fields to need the same treatment. They do not. Compare the three lines of `BetaClearToolUses20250919EditParam`, from the Claude API's context editing beta (`context-management-2025-06-27`):

```go
Trigger:      anthropic.BetaClearToolUses20250919EditTriggerUnionParam{OfInputTokens: &anthropic.BetaInputTokensTriggerParam{Value: 30000}},
Keep:         anthropic.BetaToolUsesKeepParam{Value: 3},
ClearAtLeast: anthropic.BetaInputTokensClearAtLeastParam{Value: 5000},
```

The first line is a union holding a pointer. The values 3 and 5000 sit directly in plain structs, which is how the Anthropic Go SDK defines `Keep` and `ClearAtLeast`.